# Review: onboarding notes for Claude Code language plugins

A teammate drafted these notes for a repository that holds PHP, Ruby, Lua and Liquid files. They cover code intelligence plugins, which connect Claude Code to language servers in terminal sessions.

```
Run these in your shell:
/plugin install intelephense@claude-plugins-official
/plugin install ruby-lsp@claude-plugins-official
/plugin install lua-lsp@claude-plugins-official
/plugin install liquid-lsp@claude-plugins-official
All four are maintained by Anthropic.
```

**Comment 1: wrong prompt.** `/plugin install` is entered at the Claude Code prompt, so tell readers to run `claude` first. Add that they should select **Install for you (user scope)** in the panel and that `Plugin is now active.` signals completion.

**Comment 2: binary name used as plugin name.** `intelephense` is the PHP language server binary, installed with npm. The plugin is `php-lsp`, so the line should be:

```
/plugin install php-lsp@claude-plugins-official
```

**Comment 3: the other binaries are missing.** The `ruby-lsp` plugin needs the gem of the same name. `lua-lsp` needs `lua-language-server`, available from Homebrew, a Linux package manager or its releases page. `liquid-lsp` runs on the `shopify` binary from the Shopify CLI. Point readers to each plugin's README for the install command.

**Comment 4: add a `PATH` check.** Every binary must be on the `PATH` of the shell that launches `claude`. Suggest `which lua-language-server`, or `Get-Command lua-language-server` for people on PowerShell.

**Comment 5: the last line is inaccurate.** Anthropic maintains `php-lsp`, `ruby-lsp` and `lua-lsp`. Shopify maintains `liquid-lsp`, and the official marketplace lists it.